`destination_id` and `workspace_id` are the two path parameters of the Claude API's Remove a Telemetry Destination Workspace endpoint, and both are strings.

- `destination_id` is the ID of the telemetry destination, in the form `tdst_...`.
- `workspace_id` is the ID of the workspace to take off that destination's workspace list, in the form `wrkspc_...`.

They fill the two placeholders in `DELETE /v1/organizations/telemetry_destinations/{destination_id}/workspaces/{workspace_id}`.